**Having Claude Code write the user profile code**

If you would prefer not to wire user profile IDs into your Claude requests by hand, Claude Code can write that code and put every ID in the location that the cloud platform uses, such as the request body on Amazon Bedrock. You ask for this with the `/claude-api user-profiles` subcommand. Linking is not automated. A Bedrock user, for instance, still has to link each AWS account that sends IDs to the organization that creates the user profiles.